Can a document uploaded to Anthropic's storage be fetched back later as a download? In the Claude Files API it cannot, since downloads exist only for files that skills or the code execution tool have created. The file object marks the difference in a field that reads `false` for anything you uploaded yourself, named `downloadable`.